**Q: If I delete the `fine-grained-tool-streaming-2025-05-14` header while upgrading from Claude Opus 4.5 to Claude Fable 5.2, how do I keep that streaming behavior?**

Turn it on per tool. Remove the header, then enable fine-grained streaming on each user-defined tool that needs it.

Two more beta headers go in the same cleanup for code on Claude Opus 4.5 or earlier:

- `effort-2025-11-24`
- `interleaved-thinking-2025-05-14`

If any of your code started on Claude Opus 4.1 or earlier, it sheds all three of those plus another pair:

- `token-efficient-tools-2025-02-19`
- `output-128k-2025-02-19`

Because the migration steps for older Opus models accumulate, the step for Claude Opus 4.7 or earlier also covers you, so any context-window beta header should be removed at the same time.